**Telling Claude what to change after rejecting a plan in Claude Code**

When a plan is not what the user wants, Claude Code offers a way to say what should be different: rejecting the plan comes with a feedback input for describing the changes. Real-time display of responses in VSCode came from a second addition, streaming message support. The version of Claude Code that brought both of these was 2.0.57.